**Q: I'm following the RAG lesson in "Claude with Amazon Bedrock", and the line that turns my report pieces into vectors just sits there for a while. It's one line of Python, so I figured it would be instant. Did I break something?**

A wait at that point is expected. Step 2 of the RAG (Retrieval-Augmented Generation) flow in that Claude Academy course creates an embedding, a numerical vector representation, for every chunk of the document:

```python
embeddings = [generate_embedding(chunk) for chunk in chunks]
```

The code is short, but the list comprehension runs `generate_embedding` for each item in `chunks`. The step therefore involves multiple API calls and takes some time to complete. When it finishes, `embeddings` holds one vector per chunk, ready to be stored in the vector database in step 3.